`inferenceAnthropicAwsRegion` and `inferenceAnthropicAwsWorkspaceId` are Claude Desktop on 3P keys that describe a Claude Platform on AWS workspace. Both are strings, available since version 19.9903.0. The first, labeled "Workspace region", holds the AWS region that the workspace belongs to. The second, "Workspace ID", selects the workspace that usage is billed to; its ID appears in the AWS Console under Claude Platform on AWS > Workspaces. The workspace ID key is marked consent-required for values delivered by a bootstrap server.